The analyzer subagent's inputs, in eval hill-climbing of a Claude-powered app, include the current version of the artifact being iterated on (a system prompt or skill file, for example), the train-split rows of `results.jsonl` with each case's full `grade` dict, and the matching transcripts. It finds the cases doing worst on the round's target metric and adds a couple doing best for contrast. From that comparison it names the single behavior that most often costs the metric.